**Projects and Skills in Claude**

Projects and Skills are two Claude features that serve a shared purpose: they give Claude reusable context, meaning context that can be used again in later work. The Claude 101 course on Claude Academy teaches both. It reaches them after covering a first conversation and the basics of effective prompting, and using them for reusable context is one of the course's learning goals.